While testing a Zoom connection for a language school's app, Ravi reloads the callback page and the token request fails. Later, after copying settings to a new server, it fails again with a different message. The Zoom plugin's authentication guide, in Anthropic's knowledge-work-plugins repository, covers two OAuth errors that fit these cases.

`invalid_grant` is caused by an authorization code that has expired or has already been used. The solution is to restart the OAuth flow, which sends the user back to Zoom for a fresh code.

`invalid_client` is caused by wrong credentials. The solution is to check the client ID and secret, which the guide's Express.js example reads from `ZOOM_CLIENT_ID` and `ZOOM_CLIENT_SECRET` in `process.env`.

The first error points at the code, and the second points at the app's own credentials.